Last month Aisha, a procurement manager, took the short route through setup. The vendor reviews now feel slightly off, and she wants to fix that without knowing how much must be redone.

On its quick start path, the cold-start-interview skill of the ai-governance-legal plugin (Anthropic's claude-for-legal repository) asks only about regulatory scope and Part 0, which covers role, practice setting and integrations. It writes `[DEFAULT]` markers on everything else in the config. According to the skill's closing message, output that feels off usually points to a default that should be tuned, and the skill producing it will say which one.

Aisha has two commands:

```
/ai-governance-legal:cold-start-interview --full
/ai-governance-legal:cold-start-interview --redo <section>
```

The first runs the whole interview at any time. The second redoes one part.